Successful responses say nothing about the health of prompt caching on the Claude API. A request that misses the cache completes just like one that hits it; no error is returned and nothing announces the miss, while costs rise. Evidence has to come from the token counts attached to each response, such as `cache_read_input_tokens` for tokens served from cache. Those counts live in the `usage` object, the sole ground truth for whether caching works.